Right after a test run is submitted to the executor, no test output exists yet, but Claude's tool call still gets an answer. Anthropic's Python example for async tools on the Claude Messages API replies with a four-key block that names the package and says the tests are in progress:

```python
{
    "type": "tool_result",
    "tool_use_id": tool_use_id,
    "content": f"Started the tests of {package}. They are still running.",
    "status": "running",
}
```

A `tool_result` of this kind is called a running result.